**I load Compliance API local session messages into a database and sort by `created_at`, like I always do. Some conversations come out scrambled, and lots of rows have identical timestamps. Is that a bug?**

The duplicates are expected, and the sort is the problem. The local session messages endpoint (Claude Enterprise, sessions on users' machines) rebuilds a transcript from captured Claude API calls. Every message reconstructed from one inference call is stamped with that call's time, so neighbors often tie. A user prompt and the assistant reply to it can both show `2026-07-09T14:02:11Z`.

Preserve the order the API returns instead of re-sorting by timestamp; it is oldest first by default. For identifying rows, the message `id` stays stable while the turn is retained.